**`022`: the umask limit for Compose preparation**

`022` is the umask threshold for preparing a Docker Compose upgrade of self-hosted Claude Managed Agents. With a stricter umask, the new stack doesn't start. If yours is stricter, reset it before you extract the archive:

```bash
umask 022
```

The step just ahead of this one is placing the new archive in a permanent directory, since that location is where the new stack will run.